**Q: Manual steps for the Slack Managed Agents quickstart, without the Claude walkthrough?**

After `cd managed-agents/slack` and `bun install` in the anthropics/claude-quickstarts repository, the by-hand route is four commands:

```bash
ant auth login
ant apply agents environments
cp .env.example .env
bun run dev
```

The first command authenticates the `ant` CLI with Anthropic, and you can `export ANTHROPIC_API_KEY` in its place. The second creates the agent and its environment and records their IDs in `claude-lock.json`. Once you have copied the env file, follow the local dev checklist in `skill.md` for the Slack and webhook halves. The last command starts the server, which must be up before you save the Request URL in Slack.